# How to Upgrade a Zoom Meeting SDK Linux Bot

The partner-built Zoom plugin in the GitHub repository anthropics/knowledge-work-plugins includes a scenarios guide for bots built on the Zoom Meeting SDK for Linux. The guide gives five steps to follow whenever the SDK updates.

1. **Read the release notes.** Look for breaking changes.
2. **Check the header files.** They show the actual method signatures.
3. **Test compilation** with the flag `-Werror=deprecated`.
4. **Update authentication** if new token types were added.
5. **Verify the raw data flow.** Confirm that it still works.

Two of the common breaking changes in the guide are worth watching for during these steps. An enum value may be renamed, as in its example of `SDKERR_NORECORDINGINPROCESS` turning into `SDKERR_NO_RECORDING_IN_PROCESS`, and the fix is to map old names to new ones. A field may become required, as in its example of `app_privilege_token` becoming mandatory, and the fix is to add that field to config.

For step 4, the guide's resilient bot checklist sets the order of authentication fallbacks: the OBF token first, the ZAK token second, and the password last. Tokens should also be regenerated before they expire so that they stay fresh.

For step 5, the guide's runtime capability test is relevant, because starting raw recording is what enables raw data access in its transcription bot pattern:

```cpp
// Runtime capability testing
bool test_raw_recording() {
    auto* ctrl = meeting_service->GetMeetingRecordingController();
    return ctrl && ctrl->CanStartRawRecording() == SDKERR_SUCCESS;
}
```

The function returns true only when the recording controller is non-null and `CanStartRawRecording()` returns `SDKERR_SUCCESS`.